To look up an account at a custodian, a data read needs an identifier, while the advisor and any written document should only ever see a masked account number. The two needs are met in different places. The dispatch that sends out the read holds the system's own key for the account if the system supplies one, and the full account number if it does not. No full number may appear in anything displayed or in a document. The arrangement comes from `partials/rules/account-only-systems.md` in Anthropic's Claude for Financial Advisors plugin.